**Who sees a group, and when a change shows up**

No visibility choice hides a Claude Enterprise group from Owners, Primary Owners, or custom roles with Identity & Access access, because they see all groups regardless. For other members, an admin decides the audience one setting at a time. Opening it to the entire organization means selecting "Everyone," limiting it to those inside the group means selecting "Group members," and checking neither leaves it off. A few minutes may pass before a change appears in-app. Each group's present state is listed in the Visibility column of the groups list.